**The Managed Agents MCP server: frontend, backend and nine tools**

Anthropic's claude-quickstarts repository includes a TypeScript server, `managed-agents/mcp-server-typescript`, that makes Claude Managed Agents sessions available as tools over MCP (the Model Context Protocol). Its design divides the work between two places. Claude Desktop is the frontend, and Managed Agents is the backend. The Claude that a user types to in Desktop serves as a relay: it passes the user's words to `send_message`, calls `wait_for_idle` to block until the managed agent has finished, and then shows the reply. Tool use, code execution and repo edits all take place in the Managed Agents session, and none of that work happens in Desktop.

The server exposes nine tools. Eight of them are straight 1:1 wrappers around Managed Agents endpoints:

- `list_agents`
- `get_agent`
- `create_session`
- `send_message`
- `interrupt`
- `get_session`
- `list_events`
- `archive_session`

The ninth, `wait_for_idle`, wraps no single endpoint. It is a shim that bridges two communication styles. MCP is request/response, so a tool call is made and one result comes back. A Managed Agents turn, in contrast, completes over SSE (server-sent events). Something therefore has to follow the stream until the session is idle, and it has to do so inside a tool call. `wait_for_idle` performs that job.

The MCP server itself is stateless. The only piece of state is `session_id`, which `create_session` returns. The frontend Claude holds that value and passes it to every later call.